**Does the prefix on my key tell me whether it can read claude.ai chats?**

*I've been handed two Anthropic keys and no labels. One of them is supposed to work with the Compliance API.*

The prefix tells you the key type. A Compliance Access Key starts with `sk-ant-api01-...` and is created in claude.ai. It is the only kind of key that can be granted the `read:compliance_user_data` and `delete:compliance_user_data` scopes, so that is the one to use, provided it was given the scope you need. A key starting with `sk-ant-admin01-...` is an Admin API key. The Compliance API's chat, file, project and attachment endpoints are not available to Admin API keys, and a call authenticated with one returns 403 Forbidden. These endpoints also serve Claude Enterprise organizations only.